A museum's IT administrator, Tomasz, wants to turn a rule that allows Claude to reach an old ticketing host into a rule that blocks it. His scripts refer to the rule by identifier, so he would rather not delete and recreate it.

The beta Claude Tag API handles this with Update Bundle Domain. A Bundle Domain is an entry by which a Bundle, a set of access granted to Claude, allows or blocks requests to hosts.

```
POST /v1/organizations/claude_tag/bundles/{bundle_id}/domains/{domain_id}
```

The entry keeps its identifier through the change, so his scripts still point at it. The update is partial: any field he leaves out stays unchanged, and that holds inside `match` as well. One case needs more. A request that changes `action` must also send `ports`, `methods`, and `path_patterns`, so Tomasz includes all three along with the new `action`.